Anyone taking part in Code with Claude 2026 as an attendee, speaker, sponsor or volunteer, whether in San Francisco, London or Tokyo, has to accept one shared set of conduct rules, and Anthropic enforces those rules for the whole length of the conference. They belong to a larger document, the event's Terms & Conditions, which supplies the meaning of any capitalized term that the rules leave undefined. The rules are published as the Code with Claude Code of Conduct.